The Zoho Billing MCP connector, which appears in the Claude marketplace under the title Zoho Billing, lets AI assistants work with billing and subscription data in natural language. Its listing names the kinds of records it can manage: customers, subscriptions, invoices, payments and plans. The list ends with a broader category, "related billing records," so those five named types are not the only ones it covers.